**Why taking the first block misses the tool call**

Code that reads only the first content block of a Claude API response can get prose where it expected a tool request. The Claude Cookbook recipe "Using a calculator tool with Claude", dated April 3, 2024 and configured for `claude-opus-4-1`, recorded exactly that order when the stop reason was `tool_use`: a `text` block came ahead of the block requesting the calculator. Its Python code avoids depending on position:

```python
tool_use = next(block for block in message.content if block.type == "tool_use")
tool_name = tool_use.name
tool_input = tool_use.input
```

The check that finds the call is `block.type == "tool_use"`.